**Redirect URIs and Target Link URI for the Claude LTI key**

Redirect URIs and Target Link URI are two separate fields in the Claude LTI Developer Key, which a Canvas administrator creates to connect Canvas with Claude for Education. Both hold the same address:

```
Redirect URIs:   https://claude.ai/lti/launch
Target Link URI: https://claude.ai/lti/launch
```

The key's login and JWK fields use different addresses, under `https://claude.ai/api/lti/`, while this launch address has no `/api` segment.